**Limiting an Anthropic bot without blocking it**

An owner who is willing to be crawled but wants less crawling activity does not need to shut Anthropic's bots out completely. Two lines in robots.txt can restrain a bot such as ClaudeBot, which collects web content for possible model training:

```
User-agent: ClaudeBot
Crawl-delay: 1
```

The second line uses Crawl-delay. Although that directive is a non-standard extension to robots.txt, Anthropic supports it.